Both directions of a marathon-training app's weather lookup are hand-coded. One method reads the city out of Claude's arguments, and another glues together a JSON string with escaped quotes to report the temperature.

The Anthropic Java SDK's beta types include a helper for each job. `BetaToolUseBlock.input(Class<T>)` parses a tool call's JSON parameters into an instance of the tool class. `BetaToolResultBlockParam.Builder.contentAsJson(Object)` passes a result object back to Claude:

```java
static class Weather {
    public String temperature;

    public Weather(String temperature) {
        this.temperature = temperature;
    }
}

GetWeather tool = toolUseBlock.input(GetWeather.class);
Weather result = tool != null ? tool.execute() : new Weather("unknown");

BetaToolResultBlockParam toolResult = BetaToolResultBlockParam.builder()
    .toolUseId(toolUseBlock.id())
    .contentAsJson(result)
    .build();
```

`GetWeather` is the app's tool class, registered with `addTool(GetWeather.class)`, and its `execute()` method returns a `Weather`. It must be a top-level or `static` nested class, since Jackson Databind, which deserializes tool inputs, cannot instantiate non-static inner classes.